When a link does nothing in a design brought into Claude from the standalone Claude Design site, first check whether Properties or comments are open, because either one pauses links. If both are closed, the target may be the cause: a non-page file like a PDF or an Excel file won't open, and neither will some same-page jump links. Looking for Play mode won't help, as moved projects lack it and links work by a direct click on the page.